**Finding failed tool calls in Office agents traces**

To find tool calls that failed in Office agents, filter on the boolean outcome `tool.success`, then read the failure's classification in `tool.error_type`, an attribute that appears when a call fails. For the lifecycle of a call, four timestamped span events are defined: `tool_init`, `tool_run`, `tool_result` and `tool_error` (which includes `error_type`). The attributes and events all belong to the `agent.tool_execution` span, one per tool call. Claude Enterprise, Bedrock, Vertex AI and gateway deployments get this data by pointing the add-in at their own OpenTelemetry collector.